**My call to list our Claude API service accounts only returns 20 entries, but we have far more. Can I pull all 300 in one request?**

Not in a single request. On `GET /v1/organizations/service_accounts`, the List Service Accounts endpoint, the optional `limit` query parameter controls how many results come back per page. It defaults to 20, which explains what you're seeing, and it accepts values from 1 to 100.

Set `limit=100` for the largest page, then fetch the remainder by passing each response's `next_page` cursor as the `page` parameter of the next request. Every request needs an OAuth access token with the `org:admin` scope, not an Admin API key.